**`modelPicker` example with two Bedrock deployments**

This `modelPicker` value, placed in `managed-settings.json`, adds two Amazon Bedrock deployments to Claude Code's `/model` picker. Because `replaceBuiltInOptions` is not set, the rows come after the built-in lineup. The first row is labeled "Opus (production)". The second is labeled "Sonnet (production)" and has "Day-to-day work" as its description. Claude Code v2.1.242 or later is required.

```json
{
  "modelPicker": {
    "options": [
      { "model": "us.anthropic.claude-opus-4-8", "label": "Opus (production)" },
      {
        "model": "us.anthropic.claude-sonnet-4-6",
        "label": "Sonnet (production)",
        "description": "Day-to-day work"
      }
    ]
  }
}
```